`"thinking.type.between_tools" is not supported for this model.` is the opening sentence of a 400 error message that the Claude API returns for Claude Sonnet 5.6. It appears when a request includes this setting:

```text
thinking: {"type": "between_tools"}
```

Claude Sonnet 5.5 treats that setting as the switch that turns thinking off. Claude Sonnet 5.6 runs every request with adaptive thinking and can't honor it. Code that previously ran without thinking should move to adaptive thinking at `low` effort.